A developer deciding which tools an agent can use in Claude Managed Agents makes that choice while creating the agent. The create call is `POST https://api.anthropic.com/v1/agents`, sent with the `anthropic-beta: managed-agents-2026-04-01` header. The tool settings go at the outermost level of its JSON body, as a sibling of the agent's `name` and its `model` (for example `claude-opus-5-6`). The field that carries them is the `tools` array.